**Q: My MCP elicitation options have both a `const` and a `title`. Which one is which, and which goes in `default`?**

`const` is the enum value, and `title` is the display label for that option. This applies to both titled enum schemas for `elicitation/create` forms in the Model Context Protocol (MCP), version 2026-07-28: `TitledSingleSelectEnumSchema` and `TitledMultiSelectEnumSchema`. One option looks like this:

```json
{ "const": "#FF0000", "title": "Red" }
```

Here the value is the hex code `#FF0000`, and "Red" is its label. In the MCP examples, `default` holds the `const` value and not the title. The single-select example sets `"default": "#FF0000"`, and the multi-select example sets `"default": ["#FF0000", "#00FF00"]`. Neither one uses "Red" as a default.